Peer mentorship programs and certification programs both appear in Anthropic's Enterprise AI Transformation Guide for Retail as ways to upskill staff in AI. Peer mentorship, the guide says, pairs experienced users with beginners, which builds skills while creating support networks. Certification programs validate competency, and they signal organizational commitment when they are tied to promotion decisions.